Core business, key products/services, competitive positioning and growth drivers share one quadrant of a strip profile slide, while HQ, founding, employees, CEO, CFO, market cap and industry fill the overview quadrant beside it. Above both, a header shows the company name, ticker and logo, and beneath the slide's content sits the line "Source: Company filings, FactSet". This placement comes from the layout template of `/one-pager`, the Investment Banking plugin's one-page profile command in Anthropic's anthropics/financial-services repository.